Twenty is the default page size when a Claude Enterprise organization lists its connectors through the beta Claude Connectors API, and no page can hold more than 100. The size is set with `limit`, whose minimum is 1. To continue past a page of `GET /v1/organizations/connectors`, take the token returned next to the `data` array and send it unchanged as the opaque `page` cursor in the next request. That token is the `next_page` field, a string or null.